**Decision guide: shaping how Claude Tag behaves in one Slack channel**

With Claude Tag, Claude works in Slack channels, and there are several places to adjust its behavior in a channel. Pick by what you want to change.

**You want Claude to answer without being tagged, or to stop doing so.** Use **How Claude participates** on the channel's Configure page. That setting governs automatic replies: whether Claude responds in the channel when nobody has @-mentioned it.

**You want a rule that Claude reads at the start of all new work in the channel.** Write it in **Channel instructions**, a field on the same Configure page. Claude reads this field in every new session in the channel. It suits the channel's purpose, its conventions, the tone of replies, and things Claude should do or avoid there. Channel members can write it unless an admin has restricted editing.

**You want to pass on something quickly in conversation.** Say it in the channel and ask Claude to remember it. That goes into channel memory, which anyone in the channel can add to.

**Both would work.** Precedence decides it. Channel instructions outrank channel memory, so a standing rule that should prevail over remembered notes goes in the instructions field.

**An admin has already written instructions.** Instructions set by an admin for the workspace or the organization remain in place. Channel instructions sit alongside them.

Timing matters when you edit Channel instructions. After you save the field, the new text applies to new sessions started in that channel, so a new session is where to look for the change.